**Error code `domain_limit_exceeded`: two ways forward**

With `domain_limit_exceeded`, the Claude Tag API reports that a Bundle has hit its domain limit. The status is `400` and the message is:

```text
the bundle holds as many Bundle Domains as it can
```

One option is to delete a domain entry first. The other is to add the host to an entry that already exists, provided it has the action, ports, methods and paths that you want. The API is in beta and only Claude Enterprise organizations have access.